Teams that keep the certificate authority (CA) key out of their Claude Enterprise MCP tunnel deployment take on a recurring task: they renew the proxy's server certificate themselves, ahead of its expiry. No automation in the cluster covers it, because a deployment set up this way runs neither a setup component nor a renewal job. The certificate option that works like this is "Your own server certificate", in which you issue `tls.crt` and `tls.key` from your own CA and give them to the proxy.